**Q: I spent the morning with Claude cleaning a dataset and tuning a classifier, and the `claude-api` skill never showed up. It's all AI work, so is mine broken?**

Nothing is broken. The `claude-api` skill is an Agent Skill holding reference material for Anthropic's APIs, and it is meant to stay inactive for ML and data-science work. General programming tasks don't activate it either.

What does activate it is a request to build, debug, or optimize something with the Claude API, an Anthropic SDK, or Claude Managed Agents (beta). Asking Claude to debug a failing Claude API call would bring it in automatically, and so would asking for help building on Managed Agents. Cleaning data or refactoring unrelated code would not.